Anything moved, with Claude, from simple single-page tools to full-stack, multi-platform applications with backends, mobile apps, API and AI integrations, and product paywalls. In Anthropic's case study on the startup, co-founder Marcus Lowe said a baseline level of quality is needed for that move and that "Claude helped us reach that level of quality." He also said reliability at scale let the team focus on building the agent and solving the full user job rather than just making the AI function.